Every offer call Samir hosts opens with the same three slides about company mission, and he can see candidates tune out. As a sales director closing a strong finalist, he wants the first minute to be about her, yet he has no time to comb through interview notes.

Claude Cowork can personalize the deck if the prompt asks for it. Samir places the candidate summary in his working folder, gives Claude access in the Claude desktop app, and includes this in his offer-package request:

```
build a short HTML presentation I can screenshare on the offer call covering the role, the numbers, and why we're excited about them
```

The phrase "why we're excited about them" does the work. It pulls specifics from the candidate summary into the screenshare deck, so the call starts on what this person brings instead of a generic pitch.